Front-end developer Ingrid wrote a Node.js script for the bar at the bottom of Claude Code. It parses its input on the second line, before anything has arrived, and crashes.

Claude Code delivers JSON session data to a status line script on stdin, and Node.js reads stdin asynchronously through events. The working pattern appends each chunk in a `data` handler and calls `JSON.parse(input)` only inside the `end` handler, once the input is complete:

```javascript
#!/usr/bin/env node
let input = '';
process.stdin.on('data', chunk => input += chunk);
process.stdin.on('end', () => {
    const data = JSON.parse(input);
    const model = data.model.display_name;
    const pct = Math.floor(data.context_window?.used_percentage || 0);
    console.log(`[${model}] ${pct}%`);
});
```

Optional chaining (`?.`) handles null fields safely, and `|| 0` supplies a number when the context percentage is missing. All of Ingrid's output code belongs inside the `end` callback.